A product counsel at a game studio notices that her AI review tool sometimes says "you can handle this" and sometimes tells her to bring in the general counsel. She wants to know what drives that choice.

In the ai-governance-legal plugin from Anthropic's claude-for-legal repository, it comes from an answer she gave during setup. The cold-start-interview skill asks who signs off when a review finds something needing a more senior person, and she named a person, a role, or said "I decide myself." That answer feeds every skill's routing logic. The skills /use-case-triage (which checks proposed AI uses), /vendor-ai-review (which reviews vendor AI agreements) and /reg-gap-analysis (which compares new regulations against her stated scope) all check the escalation matrix before telling her to hand something up. That check is how the plugin picks between "you can handle this" and "loop in [X]."